**I keep spotting `relay disconnected, reconnecting` in the tunnel client log of our Claude Enterprise MCP tunnel. What's a relay, and is this an outage?**

In that log, `relay` is the name for Anthropic's tunnel endpoints. The line is expected: Anthropic may close a connection at any moment, for example while deploying. The tunnel client reconnects without help, and new requests go over another open connection.

Start troubleshooting only when one of these happens:

* The `attempt` value keeps climbing.
* Every connection stays down for more than 1 minute.
* A pod stops being Ready.

Then treat it as a client that never connects: run the tunnel client's `doctor` command and fix whichever check fails.